**Our Claude Meetings assistant dropped out of a call, and `leave_cause` is blank on most of the records I pulled. Am I checking the wrong field?**

The field is right, but it is filled on only some records. In the Compliance API's `meeting_assistant_updated` activity, returned by GET `/v1/compliance/activities`, `leave_cause` explains why the Claude Meetings assistant left, and it is set only when `action` is `ended`. Records with actions like `joined`, `paused` or `join_failed` won't have it. On the `ended` record you can see values including `asked_to_leave`, `meeting_ended`, `meeting_idle`, `notice_not_posted` and `participants_not_verified`. The remaining possibilities are `removed_by_host`, `service_ended`, `stop_requested` and `unspecified`.